**Q: macOS, Claude Code, `EPERM` on my working directory in `~/Downloads`. Steps to fix?**

That error usually means macOS is blocking your terminal app from the folder, so begin by restarting the terminal. Quit it with Cmd+Q, open it again, return to the folder and run `claude`.

If that doesn't help, run `ls` in the folder as a test. When `ls` still fails, open **System Settings > Privacy & Security > Files and Folders**, turn on the folder for your terminal app, and then reopen the terminal. After that, go back to the folder and run `claude` again. These steps also apply to working directories in `~/Desktop`, `~/Documents` and iCloud Drive.